Signing in to Vertex AI from Claude Desktop involves a Google account chooser, and organizations federated to a third-party identity provider want their users to arrive at the correct account automatically. On 2026-06-11, version v1.12603.1 gave administrators of third-party (3P) deployments a way to fill that chooser in advance. The managed configuration key for this purpose is `inferenceVertexOAuthLoginHint`.